**SNOMED CT Terminology as a stateless proxy**

The SNOMED CT Terminology connector for Claude runs as a stateless proxy to the configured Snowstorm instance, the backend to which it passes requests. It holds no query content and no personal data between requests. SNOMED International, which owns the SNOMED CT clinical terminology, builds and maintains the connector, and these statements come from its Claude marketplace listing.